Adding a brand-new package to Anthropic's C# SDK (anthropics/anthropic-sdk-csharp), a platform engineer wonders whether she should bump version numbers herself and what makes her package actually ship.

The repository's CLAUDE.md separates automated files from manual steps. Release automation writes the package versions, meaning `VersionPrefix` and `.release-please-manifest.json`, along with the per-package `src/*/CHANGELOG.md` files. What gets built, packed and published is whatever is in the root `Anthropic.sln`, so her project has to be in that solution.

A new package additionally needs entries in `release-please-config.json` and in the manifest, `.release-please-manifest.json`. It also needs a line in the root `CHANGELOG.md`, an index that is maintained by hand, unlike the per-package changelogs.